**Q: First time doing this. Is there anything I should read up on before I connect storage that my customer controls?**

Read what your customer can see. When a customer holds their own Amazon S3 or Google Cloud Storage bucket with Enterprise Frontier Safeguards (EFS) on Claude Platform, that review comes before you connect the bucket. Two other steps belong at the same stage. During the beta, talk to your Anthropic account team ahead of attaching the bucket or registering the customer's key. And have the customer's approved user profile ready, since it must be set when you connect and can't be added later.